**Several of our Slack channels need the same tools, repos and instructions from Claude Tag. Is there a way to group that, or do I repeat it by hand each time?**

Use a bundle. In Claude Tag, a bundle is a named set of connectors, repositories, domains, plugins, and instructions that an admin adds to more than one place. You put the shared items in the bundle, then add that bundle wherever it's needed.

Bundles are managed on the **Bundles** tab under **Claude's access** at `claude.ai/admin-settings/claude-tag`. To give a particular channel a bundle, open that channel's page from the **Channels** tab, click **Add** under **Claude's access**, and pick **Bundle**.